**Channel created, settings not saved (Claude Tag API)**

A set-up request in the Claude Tag API, a beta for Claude Enterprise organizations, can succeed at setting up the Slack channel and still fail to store your settings. The remedy is to fix the settings and resend the same `POST /slack_channels` request. Repeating it is safe, since for a channel that's already set up it applies your settings and returns the same channel. You can recognize this case by an error code with the prefix `slack_channel_set_up_`.